**A refusal stood even though fallback was enabled**

A refused request can come back unrescued when it uses async tools, meaning it carries the wait tool, a running result or a late result. The Claude Messages API passes over fallback models lacking async tool support, and none may remain for that refusal's category. This skipping happens with `fallbacks: "default"`. An explicit list is stricter: one unsupported model in `fallbacks` makes the request fail with a 400 error. Retrying on another model from your client is no way around the requirement, since that model needs async tool support too.